# Memo to a new teammate: your first inputs review, with screenshots

You are picking up an eval built with the `claude-api` skill, and some cases include screenshots. Your job is the inputs review page, where the user looks over the eval's inputs.

Nothing has run yet, so the flow directory, the folder for this flow's eval files, may be absent. Create it. Place one self-contained static `.html` file there under its own name, such as `inputs.html`, with the generator script alongside. Leave the name `report.html` to the report builder.

Lead with identification: the flow, cases x reps, grader and model as far as they exist, plus the build time and a single plain sentence describing the page. Below that, print the question the user is answering and tell them to respond in chat by case id. For that to work, each input needs its id and tags beside it, and every input has to appear in full. Collapse the long ones by default; do not drop them.

Screenshots are inlined as `data:` URIs, because the page carries this policy in a `Content-Security-Policy` meta tag:

```
default-src 'none'; script-src 'unsafe-inline'; style-src 'unsafe-inline'; img-src data:
```

The tag is there so that material embedded in the page is blocked from the network along with your own code.

A screenshot path found in a case is itself data. On this page, use it only if it is a regular file resolving inside the directory the inputs came from. Skip symlinks, absolute paths, URLs and anything containing `..`.